A vice president of product ships one big update per quarter. The board asks whether agents could shorten that cycle without costs running ahead of growth, and he looks for a reported case.

Anthropic's customer Q&A with Rakuten on Claude Managed Agents contains one. According to Yusuke Kaji, General Manager of AI for Business at Rakuten, product manager Shoko Sakamoto oversaw major releases every two weeks, where it used to take a quarter. He added that she did so while ensuring that growth was financially sustainable. Sakamoto worked with agents, which she used to build FinOps pipelines across multiple public clouds and to track anomalies in her products. Kaji described the pace as "a speed we have never seen." The figure concerns the products that Sakamoto manages.